`GET /v1/user_profiles/{id}` retrieves a single Claude Platform user profile, which lets you check whether Anthropic has restricted or banned that end customer. The list operation for user profiles handles the broader case. Its `enforcement_status[]` filter, sent with both of these values, returns every user profile that has an open enforcement action (a restriction or a ban):

```
enforcement_status[]=restricted
enforcement_status[]=banned
```